**Q: Our finance team plans everything in euros. Can the spending cap on a Claude Managed Agents deployment be set in EUR?**

Not at present. When you create a deployment through the Claude API's beta `POST /v1/deployments` endpoint, the optional `budget` sets a spend ceiling for each session, and its `max_list_cost.currency` field takes an uppercase ISO-4217 currency code. `USD` is currently the only code supported. The accepted set is closed, so being a valid ISO-4217 code isn't enough, and the set expands only when a new currency is priced. Express your cap in US dollars, write the code in capitals, and give the amount in cents as a string:

```json
"max_list_cost": {"amount": "5000", "currency": "USD"}
```

That example is a $50.00 ceiling.